Finance has told the team behind a florist's delivery-support agent to halve spending while losing at most two points of success rate. The Claude API skill's `hillclimb` command searches for such a configuration, testing one change per round against an evaluation set.

Anthropic ran it on tau2-bench retail on September 6, 2026, with prompt caching on. It began at Claude Opus 5 with default effort: $0.142 USD per task, 76.0% passed. It ended at Claude Sonnet 5 with `low` effort plus one cost-neutral prompt edit: $0.055 USD, 74.3%. That is 61% cheaper, scored on 57 held-out tasks.

The margin was thin. On three fresh runs, the result stayed inside the preset 2-point band by just 0.14 of a task and landed below the 43-of-57 floor the search had registered. These were earlier Opus and Sonnet models, so the florist's team should search on its own tasks.